An export client is already running at an airline catering company, pulling chats from its Claude Enterprise organization. Now the developer has been asked to make the same client refuse prompts that fall outside a team's assigned project, and he is hunting for a "reject" option.

The client uses the Compliance API, a retrieval tool for audit and export. It acts after the fact, so the request has already been handled by the time its record is fetched.

Real-time blocking is the job of Inference hooks. Anthropic sends the transcript to the company's AI security server, an HTTPS service, before inference runs. If the server returns `deny`, the request never reaches the model, and the user sees the verdict's `deny_reason` followed by a standing message that administrators configure; in voice mode, the deny reason isn't shown. Verdicts are only allow or deny, with no rewriting or redacting of prompts.